### Automating a fix for a profile that's already connected

**Asked with an assumption:** When Claude linked billing (beta) returns `user_profile_already_linked` starting `This user profile already has an active connection`, that surely means the customer switched organizations. Can my code clear the old link automatically?

**Answer:** That's risky, because unlinking stops billing this profile's customer. The description tells you only that the profile you sent is connected to another organization. The person might simply be signed in to an account that can't approve for the linked one.

Ask the customer whether they want to move. If they're staying, keep the connection, and have someone with the Admin or Billing role in the linked organization give any approval you still need with the same profile. If they want to move, follow the procedure for moving a customer to another organization.